# Code review: a Python counter for uninspected requests

A developer at a Claude Enterprise organization wants a weekly count of requests that skipped inspection by Inference hooks, the feature that asks the organization's AI security server to allow or deny requests before Claude processes them. The inputs are strings already extracted from the Activity Feed.

```python
SERVER_FAULTS = {"endpoint_timeout", "endpoint_error", "internal_error"}

def uninspected_total(reasons, activity_names):
    failed = sum(r in SERVER_FAULTS for r in reasons)
    trips = activity_names.count("inference_hooks_circuit_breaker_tripped")
    return failed + trips
```

**Rename the set.** `internal_error` marks a failure on Anthropic's side. Only `endpoint_timeout` and `endpoint_error` (any other problem calling the server) concern the call to our endpoint.

**State the mode assumption.** These reasons are logged only while **Enforce verdicts** is on and **Mode** is **Allow the request**. Under **Block the request** or **Shadow mode**, failed requests get no individual entry, so `failed` would be zero during real failures.

**Don't add trips to requests.** The trip activity appears once per circuit breaker trip, not once per affected request. While the breaker is tripped, the feed receives no per-request Inference hooks activities, so that single entry stands for the whole window. Report trips separately, and send them to the SIEM as alerts.

**Check a prerequisite.** Without the Compliance API enabled for the organization, trips aren't recorded and `trips` stays at zero.

**Drop the planned duration metric.** The breaker's automatic recovery is not recorded in any mode, so the feed has no recovery entry to subtract from.

**Consider the other record types.** The feed holds four kinds of Inference hooks activity: configuration changes, denials, breaker trips and requests that proceeded because no verdict could be obtained. Denials carry identifiers that join to our server's own records, which would suit a second report.